Nadia writes an add-on for Claude Code and wants a faint hint to appear inside the box where people type, without that hint ever being sent along with their message. Her colleague Omer also needs Hebrew labels to read the right way.

Claude Code 2.1.300 added a display feature for each need in mods, the add-ons that hook into Claude Code and draw in its interface. For Nadia, a mod's prompt decorations gained `virtualText`. It is text drawn in the prompt box that never enters the draft or the submitted prompt, so her hint stays purely visual.

For Omer, a mod's `Text` element gained a `dir` prop for right-to-left text. On Windows and in VS Code's terminal, the rows of that `Text` read in the right-to-left direction and sit flush right.